"If the office chores got done without me, what would I actually see?" The owner of a small bakery asks this after another evening lost to paperwork. He is curious whether any software maker is building toward that result.

One company that states such a goal is freee. According to the page for its Code with Claude session, freee wants back-office work to finish itself, with only the outcome reaching the customer. The route it describes is a ground-up rebuild of its product, intended to make freee the SaaS, meaning software as a service, that AI finds easiest to use. Ryu Yokoji, freee's Co-Founder and CAIO, presented this effort in the session. For the baker, the stated aim matches his question: the customer would receive the result, and the work behind it would complete on its own.